Signing in again is the second remedy, not the first, when an interactive Claude Admin API session begins to get 401 responses. The `org:admin` token from the `ant` CLI is short-lived, so begin by refreshing `ANTHROPIC_AUTH_TOKEN`: export it anew from `ant auth print-credentials --profile admin --access-token`. If that leaves the 401s in place, a new sign-in followed by another export is needed. Use the same form as before, whether it had `--admin` or `--scope "org:admin"`, of the command `ant auth login`.